**I'm new to the admin side of the Claude API. What exactly is a "service account"? Is it a kind of teammate login?**

It isn't a person's login. In the Claude API's beta organization endpoints, a service account is a named, non-human identity that lives inside your organization and stands for a workload. A name like `ci-deploy-bot` is typical. Its purpose is to be the thing that workload identity federation (WIF) rules target. You create one with `POST /v1/organizations/service_accounts`, using an OAuth access token with the `org:admin` scope, and the response is a `BetaServiceAccount` object whose `type` is `"service_account"`.